# Migration ticket: move the data-cleanup agent from Claude Haiku 3.5 to Claude Haiku 5.5

**Background.** The agent calls the Messages API with `claude-3-5-haiku-latest`, an alias of `claude-3-5-haiku-20241022`. It runs scripts with the code execution tool and changes files with the text editor tool. A second deployment uses Claude Models on Google Cloud (Google managed), and one older script still names Claude Haiku 3.

**Phase 1: changes shared with Claude Haiku 4.5 migrations.** A move from Claude Haiku 3.5 or Claude Haiku 3 begins with the full list that applies to Claude Haiku 4.5 code, including thinking configuration, token recounts, and replacing assistant prefill (a final assistant turn that the model continues). Finish this phase first.

**Phase 2: changes for older Haiku models.**

1. Set the model to `claude-haiku-5-5` wherever `claude-3-5-haiku-latest` or `claude-3-5-haiku-20241022` appears. Do the same for `claude-3-haiku-20240307` in the older script.
2. In the Google Cloud deployment, `claude-3-5-haiku@20241022` becomes `claude-haiku-5-5`.
3. The agent declares `code_execution_20250522`, which is Python-only. Upgrade it, because Claude Haiku 5.5 takes `code_execution_20250825` and versions after it.
4. Switch the editor to `text_editor_20250728`, whose tool name is `str_replace_based_edit_tool`.
5. Delete the agent's instructions and handler for `undo_edit`, since `text_editor_20250728` lacks that command.
6. Complete the remaining items in this phase: stop reason handling, trailing newlines in tool parameters, and a prompt review.

**Acceptance criteria.** No Claude Haiku 3.5 or Claude Haiku 3 ID remains in either deployment, the code execution version is `code_execution_20250825` or newer, and nothing refers to `undo_edit`.